**Text Completions calls that vanish after a Python upgrade**

A Python project that still calls the legacy Text Completions API, sets client-side `compaction_control` on the tool runner, or passes `top_k`, `top_p`, or `temperature` to Messages methods depends on features that a major SDK release took out. The interpreter matters too, as anything older than Python 3.10 was no longer supported. For before-and-after snippets of each change, the `anthropic-sdk-python` repository provided a v1 migration guide. The release was v1.0 of the Anthropic Python SDK, dated August 20, 2026.